An application developer sends a follow-up message to an agent session that went quiet earlier. In the dispatcher's activity the same work id appears a second time, and she suspects a duplicate.

It is a new handoff. In the work queue that `cma-dispatcher` (anthropics/anthropic-cli) polls for a CMA environment, the work id is the session id, so every item for one session carries the same id. When a message reaches a session whose worker has exited, the CMA API queues the item again.

The worker is the `worker` container in the session's sandbox pod. Once it is gone, the dispatcher hands the same id off afresh and resumes the session's suspended Sandbox. A repeated work id after the worker's exit is how a session continues.